**`fallbacks=[...]` and `fallbacks="default"`**

`fallbacks`, the beta Claude API parameter that re-runs a refused request on another model, accepts either an array of models or the scalar `"default"`. An array works under `server-side-fallback-2026-06-01` or `server-side-fallback-2026-07-01`. The scalar needs `server-side-fallback-2026-07-01`. The Batches API rejects both forms, neither is available on Amazon Bedrock, Vertex AI or Microsoft Foundry, and the parameter is not listed for Claude Platform on AWS. The array form with the June beta in Python:

```python
response = client.beta.messages.create(
    model="claude-fable-5-2",
    max_tokens=16000,
    betas=["server-side-fallback-2026-06-01"],
    fallbacks=[{"model": "claude-opus-4-8"}],
    messages=[{"role": "user", "content": "..."}],
)
```